**Since the clinical-trial-forecast skill runs on my own computer, I've been wondering what actually leaves it. Who ends up seeing my material during a run?**

The skill's README in Anthropic's anthropics/life-sciences repository names two destinations. First, whatever the agents read during a clinical-trial-forecast run is sent to Anthropic, even though the code they write runs locally in the Claude Science sandbox. The README points to a page on how Claude Science works with your data for more on that. Second, any web search or connector that you allow receives the queries the agents send to it. That second route depends on what you permit, and research connectors can be turned off in Claude Science under Settings > Connectors.